A sensible spending limit is hard to choose until an organization has seen a month of real usage. For that reason Anthropic generally advises admins to leave usage ceilings for the final step, after deciding which groups get which products and then which models teams can use. In the terms of Anthropic's August 2026 cost guide, the Claude Enterprise sequence is access gating, then model controls, then hard spend caps.